A research analyst at an agricultural cooperative, Kwame, has inherited a Dagster+ deployment from a colleague who moved on. He needs to learn which data assets exist, where they are located, and which checks are attached, and he wonders whether Claude can look these things up.

Dagster+ MCP, a plugin in the Claude marketplace for investigating issues and taking action in a Dagster+ deployment, includes five tools for assets:

```
get_asset
get_assets
get_asset_location
get_assets_locations
list_asset_checks
```

Four of them come in singular and plural pairs. `get_asset` sits beside `get_assets`, and `get_asset_location` sits beside `get_assets_locations`, in which both nouns are plural. The fifth, `list_asset_checks`, concerns asset checks. Once Kwame adds Dagster+ MCP through the "Add to Claude" link on its listing, he can put his questions about the inherited assets to Claude.